**We run PHP and Ruby services against Claude. Do both refuse a key plus a token now?**

Both do, in the SDK releases for API version `2026-10-21`, which allow at most one credential argument per client.

```php
$client = new Client(apiKey: $key, authToken: $token); // \InvalidArgumentException
```

```ruby
Anthropic::Client.new(api_key: api_key, auth_token: auth_token) # ArgumentError
```

PHP counts `apiKey`, `authToken`, and `credentials`. Ruby counts `api_key:`, `auth_token:`, `credentials:`, and `config:`, while its platform clients keep their own rules. The old behavior differed by language, which matters when you decide what to keep: earlier PHP versions sent both values, each in its own header, whereas earlier Ruby versions sent the key and ignored the token. In Ruby, keeping only `api_key:` sends what that call sent before.